Install name and location decide how the certificate authority (CA) fingerprint command is run in a Claude Enterprise MCP tunnel leak check. On Helm, each install is queried with its own name and cluster context; on Docker Compose, the command runs in that install's own deployment directory. Unless a step says otherwise, Helm commands use `values.yaml` and the name `mcp-tunnel`. An install with another install name puts that name wherever `mcp-tunnel` appears in its steps and commands, linked pages included.